**Q: New to this. The health badge for our connector said "Not live" and now says "Not enough data". Did we fail something?**

Neither status is a failure. In the Claude developer portal, the health badge for a directory MCP server reads **Not live** while the server hasn't been published, because health appears only after publication. **Not enough data** means request errors haven't been measured for the server yet. These metrics are in beta and update daily, with a lag of up to 24 hours, so a recently published server can show that status for a while. Once request errors are measured, the badge reports Healthy, Worth a look or Degraded instead.